**I understood that Legacy ZDR customers only need a fresh workspace for Enterprise Frontier Safeguards. We also hold a BAA, so I was going to email our account rep that our existing org has no PHI. Good plan?**

Don't send that email. When a company has both a Business Associate Agreement (BAA) with Anthropic and Legacy Zero Data Retention (ZDR), it should use Enterprise Frontier Safeguards (EFS, in beta) in a new organization, not merely a new workspace.

You also shouldn't confirm that your current organization is free of protected health information (PHI). That applies to both channels: the Verification Portal and your Anthropic account team. This rule holds on Claude Platform on AWS even though a BAA alone doesn't block EFS there.